The maintainer of an open-source writing plugin lets users connect to Claude through whichever provider they already have. He wants to add a "prompt size" indicator and needs to know where it would work.

Token counting, which returns a message's input tokens before it is sent to Claude, has stable status on each of these platforms:

* Claude API
* Amazon Bedrock
* Amazon Bedrock (bedrock-runtime)
* Claude Platform on AWS
* Claude Models on Google Cloud (Anthropic managed)
* Claude Models on Google Cloud (Google managed)
* Microsoft Foundry

One entry comes with its own route: on Amazon Bedrock (bedrock-runtime), counting goes through Amazon Bedrock's `CountTokens` API, so the plugin has to call that API there. On the Claude API, the method is `messages/count_tokens`.

Token counting is also eligible for zero data retention (ZDR), although restrictions apply to Covered Models.